Suppose Claude, while planning, issues a shell command that isn't read-only or a `WebFetch` call outside the preapproved documentation domains, and no allow rule covers it. Your `canUseTool` approval callback gets the call only if the classifier review is off or auto mode isn't available. Otherwise auto mode's classifier approves or refuses it alone. Some critical-path removals are excluded from this shell command routing, which is part of the Claude Agent SDK's `plan` mode.